# Questions and answers on beta Messages types in the Claude API

**Must every tool in `computer_toolset_20260801` be configured?**
No. In `BetaComputerToolsetConfigs`, the object that configures this toolset per member, each member tool is an accepted key, and a member without a key runs on its defaults.

**What happens to a key that names no member?**
It is rejected. The fields of the object are the complete member set for that toolset version, so there is no room for extra keys.

**Is there a separate override type for each tool?**
Individual computer tools have their own. `BetaComputerZoomConfig` belongs to `zoom`, `BetaComputerWaitConfig` to `wait`, `BetaComputerTypeConfig` to `type`, and `BetaComputerTripleClickConfig` to `triple_click`.

**Does `BetaContainer` describe the computer toolset?**
The reference ties it to a different tool. `BetaContainer` carries information about the container used in the request for the code execution tool.

**Which type represents a skill loaded in a container?**
`BetaContainerSkill` does, and it is a response model.

**What can a `BetaContentBlockSourceContent` hold?**
It has two alternatives, `BetaTextBlockParam` and `BetaImageBlockParam`.

**Are `BetaContentBlock` and `BetaContentBlockParam` the same set of types?**
They are different unions, that is, different lists of permitted alternatives. `BetaContentBlockParam` covers `BetaTextBlockParam`, `BetaImageBlockParam`, `BetaRequestDocumentBlock` and 21 more types. `BetaContentBlock` covers `BetaTextBlock`, `BetaThinkingBlock`, `BetaRedactedThinkingBlock` and 15 more.